The `/pre-meeting` skill in Anthropic's Claude for Financial Advisors plugin requires a citation for every entry under Relationship Signals in its client review prep document. A signal from the meeting-intelligence tool (for example Zocks) is cited by date, with the meeting ID if the tool returned one. A signal from the CRM is cited by field name, as in "per CRM notes field". In the skill's words, "A signal with no source behind it doesn't go in the doc."